**How selections come back from a clarifying question**

A user who picks several options in a multi-select question ends up represented by a single comma-joined string of labels, not a list. Passing a list of labels as input is accepted, and it gets converted to that string form. In the Python Agent SDK this data lives in the `answers` dictionary of the `AskUserQuestion` tool, keyed by the question text and filled in on input by the permission system.

```python
def answer_for(result: dict, question_text: str) -> str:
    return result["answers"][question_text]
```